Claude models listed in Model Garden, inside the Google Cloud console, are the ones Google operates as part of Agent Platform. Using them requires the Agent Platform API (`aiplatform.googleapis.com`) to be enabled on the project, and access comes from Agent Platform IAM roles. The Google Cloud console is also where you manage them. This offering is Claude Models on Google Cloud (Google managed).